A freelance event planner, Jonah, once moved the wrong deadline because two of his tasks had nearly identical titles. Since then he likes to look at an item with his own eyes before he changes anything about it, and a text summary doesn't feel like enough.

The Astravue App for Claude suits that habit. It opens interactive task and project views inline, meaning inside the Claude conversation itself, so that the user can review them before acting. Jonah can pull up the project for an upcoming conference, look at the task he has in mind in that view, confirm it is the right one, and only then ask for the update to his Astravue workspace.